When a user cancels or a process shuts down while a slow tool call is still marked `running`, one question decides what the application does: can it still deliver what the tool actually produced? If so, the real outcome can be sent later and no early ending is needed. If not, the call should be closed so that Claude doesn't wait for it in a resumed conversation. With async tools on the Claude Messages API, closing it means writing a result with the status `failed`.